**Reading web fetch results in the Claude API**

The web fetch tool lets Claude retrieve the full content of a webpage or PDF during a Messages API request. Each fetch is answered in the response by a `web_fetch_tool_result` block, whose `tool_use_id` matches the `id` of the `server_tool_use` block that requested it.

After a successful fetch, the block's `content` has the type `web_fetch_result` and three fields. `url` is the address that was fetched, `content` is a document block with the material, and `retrieved_at` is the retrieval timestamp. A PDF arrives inside the document block as base64-encoded data:

```json
{
  "type": "web_fetch_tool_result",
  "tool_use_id": "srvtoolu_02",
  "content": {
    "type": "web_fetch_result",
    "url": "https://example.com/paper.pdf",
    "content": {
      "type": "document",
      "source": {
        "type": "base64",
        "media_type": "application/pdf",
        "data": "JVBERi0xLjQKJcOkw7zDtsOfCjIgMCBvYmo..."
      },
      "citations": { "enabled": true }
    },
    "retrieved_at": "2025-08-25T10:30:02Z"
  }
}
```

The content is not guaranteed to be the newest version at that URL. The tool caches results to improve performance and cut redundant requests, and the cache behavior is managed automatically and may change over time. Setting `"use_cache": false` on the tool definition fetches fresh content. That parameter requires `web_fetch_20260309` or later.

A failed fetch uses the same outer block. The HTTP status is still 200, and the inner object describes the failure: `{"type": "web_fetch_tool_result_error", "error_code": "url_not_accessible"}`. The error result is passed to Claude and the turn continues. An application therefore distinguishes success from failure by the inner `type`, since the status code is the same in both cases.